**Newer work exists, but members still have the version the API chose**

Two kinds of newer work can fail to reach members of a Claude Enterprise organization. One is a save in claude.ai, which leaves the served version alone until a version is chosen in claude.ai or a publish into the plugin goes through; the pin survives either event. The other is a version that had been waiting on its content scan, now stored but unserved until someone picks it. Both follow from a successful Plugins API request to `POST /v1/organizations/plugins/{plugin_id}`, which sets the pin through the API and cancels any wait.